**An agent uses a credential on an allowed host**

You restrict an environment to a short list of hosts, and the agent still uses a credential against one of them. The host restriction has not failed, since preventing credential use on a permitted host is outside what it does. This case illustrates a general rule of Claude Managed Agents, which is in beta: setting one security limit, such as the environment's allowed hosts, does not take the place of the others.